**Q: When does `sshHostSandboxUnavailable` actually apply, and where do I set it? What if I mistype the value?**

This Claude Desktop on 3P key (since version 6.28899.2) chooses `warn` or `refuse` for Code's SSH sessions when the sandbox cannot start on the host. In an administrator's configuration, it applies unless two things are both true: `allowedEgressHosts` holds `*`, and `allowedWorkspaceFolders` is unset.

An unreadable value counts as `refuse`, which stops new SSH sessions where the sandbox cannot start and all of them on Windows hosts. As for placement, if a bootstrap server or the Admin Console delivers your configuration, set the key there and not in MDM.